**Recipe: one Python helper for counting different kinds of Claude requests**

An application that handles both multi-turn chats with thinking and PDF uploads can route its counting through a single function around `client.messages.count_tokens`. The helper makes `model` a required argument, because that ID selects the tokenizer used for the count. Callers should pass the model that will really serve the request, such as `"claude-opus-5-6"` or `"claude-fable-5-2"`.

```python
import base64
import anthropic

client = anthropic.Anthropic()

def count(model, messages, **extra):
    return client.messages.count_tokens(
        model=model, messages=messages, **extra
    ).json()

# PDF request
with open("/path/to/document.pdf", "rb") as pdf_file:
    pdf_base64 = base64.standard_b64encode(pdf_file.read()).decode("utf-8")

print(count("claude-opus-5-6", [{
    "role": "user",
    "content": [
        {"type": "document", "source": {
            "type": "base64",
            "media_type": "application/pdf",
            "data": pdf_base64,
        }},
        {"type": "text", "text": "Please summarize this document."},
    ],
}]))

# Conversation with an earlier thinking block
def count_followup(question, thinking, signature, answer, followup):
    return count(
        "claude-opus-5-6",
        [
            {"role": "user", "content": question},
            {"role": "assistant", "content": [
                {"type": "thinking", "thinking": thinking, "signature": signature},
                {"type": "text", "text": answer},
            ]},
            {"role": "user", "content": followup},
        ],
        thinking={"type": "adaptive"},
    )
```

For the PDF, the file is opened in binary mode, base64-encoded and decoded to a string. That string fills `data` inside a `document` block's `source`, alongside `"type": "base64"` and `"media_type": "application/pdf"`. A sample PDF with this short prompt gives output like `{ "input_tokens": 2188 }`.

For the conversation, the `thinking` parameter travels through `**extra`, here set to `{"type": "adaptive"}` for Claude Opus 5.6. The earlier assistant turn is a content list: a `thinking` block carrying the `thinking` text and its `signature`, then the visible `text` block. A brief three-message exchange of this shape produces a result such as `{ "input_tokens": 88 }`.

Both results are estimates of total input tokens and may differ slightly from what message creation uses.